**Coordinates of the Anthropic Java SDK for tracing**

The artifact `anthropic-java`, under groupId `com.anthropic`, should be at version 3.27.0 or later for OpenTelemetry tracing. If the build file already declares an earlier version, update that declaration. Gradle writes the dependency on one line:

```kotlin
implementation("com.anthropic:anthropic-java:3.27.0")
```

Maven spells out the same three values:

```xml
<dependency>
    <groupId>com.anthropic</groupId>
    <artifactId>anthropic-java</artifactId>
    <version>3.27.0</version>
</dependency>
```